# Briefing for Engineering Leaders: Starting Points, Blockers and a Large Rewrite with Claude

**Purpose.** This briefing summarizes three Anthropic items on the Claude Resources page that bear on engineering work with Claude and AI agents.

**Where to begin.** SDLC stands for software development life cycle. Anthropic's piece "The path to an AI-native SDLC: where and how to start" covers the prerequisites and gives three steps for getting started:

1. Agree on targets.
2. Find the biggest bottleneck.
3. Fix it with one team.

**What tends to cause delay.** In "Don't let infrastructure slow down your agent build," Anthropic says that enterprise agent projects are rarely delayed because the agent is too hard to build. The more frequent blockers it names are data, access, and infrastructure.

**A case at large scale.** The service that handles every Claude Messages API request was migrated from Python to Rust. In "Migrating the Messages API from Python to Rust," engineers Arvin Aminpour and Bharat Mediratta discuss how they directed Claude through this large-scale Rust rewrite.

**How the three differ.** The SDLC piece is a method for an organization that has yet to start, and its third step limits the first fix to a single team. The infrastructure piece is a diagnosis of why enterprise agent projects stall. The Messages API item is an account by the engineers behind the migration, in which Aminpour and Mediratta describe directing Claude through the work.